**When the telemetry keys take effect in Claude Desktop 20.24353.0 or later**

`disableEssentialTelemetry` (crash, error, and performance reports) and `disableNonessentialTelemetry` (product analytics) take effect on an open app in Claude Desktop 20.24353.0 or later on third-party (3P). After either key is set to `true`, the app stops sending that category shortly after its next configuration check, with no restart needed first. `disableNonessentialTelemetry` also reaches Claude Code sessions that are already running on the device. The user still sees a request to restart the app.